Darwinbox's MCP (Model Context Protocol) server is the component that connects Claude to the Darwinbox HR platform. Its Claude marketplace listing describes the access as "secure, permission-aware" and names nine areas that it spans: Leave, Attendance, Recruitment, Onboarding, Expenses, Helpdesk, Performance, Talent and Payroll self-service. The permissions in question are the user's own role permissions in Darwinbox.